Grid mode, in Anthropic's `diligence-grid` managed-agent template (anthropics/claude-for-legal), is the `tabular-review` skill running headless across a fleet of extractor workers. It takes a folder of documents and reviews them against a column schema. Each document becomes one row, each data point becomes one column, and every cell is cited back to a verbatim source quote. The template's README calls grid mode "the M&A diligence workhorse."